Closing your laptop doesn't end a Claude Code session that runs in the cloud. The session persists, and you can watch its progress from anywhere, the Claude mobile app included. To launch such a session from a terminal, or to bring one back to a terminal and keep working locally, you need the Claude Code CLI, logged in with the same claude.ai account that the cloud sessions use.